**Briefing for administrators: where CARTO queries run and whose permissions apply**

This briefing covers the CARTO MCP Server, through which Claude works with the CARTO platform, as described in CARTO's listing in the Claude marketplace.

**Location of queries.** A query made through the CARTO MCP Server runs in the data warehouse or lakehouse that the customer has connected. The examples CARTO gives are PostgreSQL, Oracle, Amazon Redshift, Databricks, Snowflake and BigQuery.

**Status of maps and workflows.** CARTO states that "Maps and workflows remain governed CARTO assets." This holds when Claude is the one working with them.

**Permissions.** According to CARTO, Claude operates with the user's existing permissions.

**Logging.** CARTO also says that actions are logged and that they are attributable to the user.

**Administrative tools.** Ten of the tools in the listing concern administration and management. Their names are given here exactly as they appear:

- People and access: `manage_users`, `manage_api_access_tokens`, `manage_oauth_clients`
- Connections and data sources: `manage_connections`, `manage_named_sources`, `manage_data_observatory_subscriptions`
- Workspace and general administration: `admin_carto`, `get_workspace_info`, `organize_projects`, `delete`

The statements on permissions and logging are worth reading alongside this list. The tools include `delete` and `manage_users`, and CARTO's description is that Claude acts with the permissions the user already has, with actions logged and attributable to that user.